The Marketing plugin for Claude supports work across marketing channels. With it, Claude helps create content, plan campaigns, and analyze performance. The plugin also covers keeping brand voice consistent, tracking competitors, and reporting on what's working. It ships with commands such as /campaign-plan, which generates a campaign brief, and /draft-content, which drafts marketing copy.